The image-to-CAD workflow, which uses the Claude API to build a 3D model from an image of a metal part, is an example of the evaluator-optimizer pattern. In that pattern a producer creates output and a grader evaluates it. Here the producer is Claude using the CadQuery library to model the part and create a rendering, and the grading step is Claude comparing the rendering against the original image.